**Q: What number should I start with when capping advisor tool output? I'm tempted to go as low as the API allows.**

Begin at `max_tokens: 2048` on the advisor tool definition (Messages API, type `advisor_20260301`, beta). Anthropic compared caps on a hard reasoning benchmark, with n = 40 for each configuration:

| `max_tokens` | Mean advisor output tokens | Calls truncated |
| --- | --- | --- |
| unset | ~4,200 to 5,900 | n/a |
| 2048 | ~630 to 840 | ~0% |
| 1024 | ~370 to 480 | ~10% |

At 2048, the advisor model's mean output dropped roughly 7x against no cap, with near-zero truncation and no detectable quality loss. The minimum, 1024, saved more at roughly 10x, but about one call in ten was cut short.